A cancel control on your login page has a specific job when people sign up with Claude from your connector (beta on Claude Platform). Choosing it should redirect the browser to Claude's `redirect_uri`, carrying the `state` Claude originally sent plus `error=access_denied`. You show that login page, and keep Claude's saved authorization request in place, after the identity request you sent to `auth.claude.com` has been refused. The refusal reaches your server as `access_denied` on your sign-in request.